**Plugin skills in Claude Code**

A Claude Code plugin is a versioned bundle that can carry skills. Plugin skills are named with a `plugin-name:skill-name` namespace, so they never collide with per-directory skills. Choose a plugin over the repository root's `.claude/skills/` in two cases: the shared skills need a version history of their own, or they must work across repositories. A platform team can then version and update them in one place.